**Q: My understanding is that the anthropics/healthcare FDA Clinical Protocol Template treats expected dose-limiting effects as mandatory, not optional. Is that so?**

Yes. In Section 6.1.2 (Dosing and Administration), the template in Anthropic's clinical-trial-protocol skill says: "The protocol must state explicitly the dose-limiting effects that are anticipated." A neighboring instruction is conditional: if applicable, the protocol should state the conditions under which a dose change will be made. The template singles out two kinds of condition in particular, failure to respond and toxic or untoward changes in stipulated indicators. Its example of such an indicator is white blood cell count in cancer chemotherapy.